Handling meeting events in a web app built on the Zoom Meeting SDK for Web depends on which of the two integration views the app uses. Where the meeting is embedded in the page through Component View, whose client comes from `ZoomMtgEmbedded.createClient()`, events are handled with `on()`/`off()`. Where it fills the page through Client View, which is built around the `ZoomMtg` object, they are handled with `inMeetingServiceListener()`. That pairing appears in the Events row of the comparison table in zoom-meeting-sdk-web, a skill of the partner-built Zoom plugin in the anthropics/knowledge-work-plugins repository.